When a server needs to make a breaking change to an event's arguments or data, the Beta MCP Events extension has it introduce a new event name. Changes under an existing name should only add to the schemas. The schemas in question are `inputSchema`, which covers subscription arguments, and `payloadSchema`, which covers what the event delivers. A server returns both for every event type, along with the `delivery` modes it supports, from `events/list`.